`require_approval` is a value of the `action` field in two Activity Feed events for Claude Tag, `ccr_agent_proxy_rule_created` and `ccr_agent_proxy_rule_updated`. It means that the domain entry described by the event is an entry that requires approval. Because these events show the entry as it is after the change, the value reflects its resulting state. The other values are `allow` for an allow entry and `deny` for a block entry. The Claude Tag API is offered in beta, only to Claude Enterprise organizations.